Priya leads a small platform team and has a list of helper agents she wants to collapse into one loop. She has decided what should happen to each, but she cannot tell which change to make first.

Anthropic's single-agent-loop-kit repository on GitHub has a worked answer in `examples/support-desk/example-run/plan/PLAN.md`, the plan from an audit dated 2026-10-08 of a sample support desk for a made-up retailer. Its worklist states the ordering rule. Merges come first, where two subagents are combined. Folds come next, where a subagent's work moves into the main agent. As-tool changes come last, where a subagent is called as a tool. Inside each group, the highest traffic goes first.

The worklist gives each change one line. Priya can sort her list into those three groups, order each group by traffic, and write one line per change.